**The `apify-sdk-integration` skill**

`apify-sdk-integration` belongs to the Apify plugin for Claude and integrates Apify into an existing application. It covers applications written in JavaScript/TypeScript or Python, and it does the integration with the `apify-client` package. According to the plugin's listing, it is meant for adding web scraping, automation or data extraction capabilities to an app that already exists.